**Lab exercise: inspect a response and a model with the Claude API PHP SDK**

*Goal:* write a short PHP script that prints rate-limit information for one request and the context window of the model it used.

**Step 1: send the request through `->raw`.** An ordinary call returns the parsed result. To reach the HTTP response, insert `->raw` before the method name. Raw methods don't take named arguments. They take one array whose keys are the usual camelCase names, such as `maxTokens`. Don't search for `withRawResponse()`, since the PHP SDK has no method by that name.

```php
use Anthropic\Client;

$client = new Client();

$response = $client->messages->raw->create([
    'model' => 'claude-opus-5-6',
    'maxTokens' => 1024,
    'messages' => [['role' => 'user', 'content' => 'Name three rivers.']],
]);
```

**Step 2: print two headers.** `getHeaderLine()` reads a header from the raw response:

```php
echo $response->getHeaderLine('anthropic-ratelimit-requests-remaining'), "\n";
echo $response->getHeaderLine('anthropic-ratelimit-tokens-reset'), "\n";
```

**Step 3: recover the message.** `parse()` turns the raw response into the same result a normal call gives:

```php
$message = $response->parse();
```

**Step 4: look up the model.** `retrieve()` fetches a single model by ID, and `maxInputTokens` on the result is that model's context window:

```php
$model = $client->models->retrieve('claude-opus-5-6');
echo $model->maxInputTokens, "\n";
```

**Check your understanding.**

1. The request in step 1 fails and throws. Where are the headers? They are on the exception, in `$e->response`.
2. What does `$response` hold before `parse()` is called? The HTTP response, not the message.
3. Which property reports the context window? `maxInputTokens`.